An engineer auditing the models a service depends on should check both availability and the recommended successor. A model released on April 16, 2026, still available, and not retiring sooner than April 16, 2027 passes the first check. It also carries the status "Active (legacy)", which goes with advice to consider a newer release. That model is Claude Opus 4.7, and the migration to consider is to Claude Opus 5.6, the current Opus model.